A wedding photographer has booked a job two countries away and needs a room for three nights. She already uses Claude to plan her shoots, and she would rather not open five booking sites to see which one charges least for the same hotel.

Trivago, a listing in the Claude marketplace on claude.com, addresses this problem. It uses trivago's metasearch to find hotels and compare prices from multiple providers, so the comparison she would otherwise make by hand is the stated purpose of the listing. The listing's own description reads: "Use trivago's powerful metasearch to find your ideal hotel and compare prices from multiple providers."

To get it, she opens https://claude.com/marketplace/plugins/trivago and selects "Add to Claude", which opens in a new tab.